A patent search tool has a lead agent that assigns one technology area to each of several helpers. Its system prompt says, "List your teammates, find the senior expert, and message it," yet the lead agent never finds the expert model that the developer enabled.

The expert here is a Claude Managed Agents (beta) advisor, a model consulted mid-turn for strategic guidance. It is not part of the roster, the set of agents that the coordinator delegates to. The coordinator's `list_agents` tool does not show it, and `send_to_agent` cannot reach it. Adding it to `subagents.predefined_agents` or `workflows.predefined_agents` is not a fix, since it is never an entry in either list. It belongs in the `advisor` member of the `multiagent` block and works with or without a roster.

The prompt should drop the teammate lookup. The helpers' prompts should not count on the advisor either, because only the primary thread can consult it.